**Is a bucket part of zero data retention for Claude Opus 5.6?**

An Amazon S3 bucket is not required, though an existing one deserves a question: if a bucket is connected, ask AWS whether it receives data from Claude Opus 5.6. Ask AWS as well to confirm that zero data retention is on for your account before you depend on it. This route covers your own use of the model on Amazon Bedrock and is distinct from the Cyber Verification Program, which sets requirements of its own. It opens to customers eligible for Enterprise Frontier Safeguards on Amazon Bedrock.